Anneke's repository configures git to convert certain data files into a friendlier text form whenever it shows differences. In Claude Code, though, the changes to those files appear without that conversion, and she wonders whether her git setup broke.

It is intended behavior. Claude Code 2.1.222 (August 4, 2026) changed three diff displays to use raw git blob content, meaning the file contents as git stores them:

- the `/diff` view
- the Remote Control workspace diff
- file-edit diffs in Claude Code on the web sessions

All three ignore workspace-configured diff drivers and textconv, which are the git mechanisms Anneke's repository uses for its conversion. When she runs `/diff` on version 2.1.222 or later, she is looking at raw content, whatever driver the workspace defines.